**Q: An Access Transparency event has two timestamps a few seconds apart. Which one tells me when Anthropic actually viewed the content?**

Use `accessed_at`. An `anthropic_access` activity on the Compliance API Activity Feed carries two RFC 3339 strings with different meanings:

```json
{
  "created_at": "2026-06-08T17:12:09.812446Z",
  "accessed_at": "2026-06-08T17:12:06.478035Z"
}
```

`accessed_at` marks the moment of the access, and it might be earlier than the point at which the activity shows up in your feed. `created_at` marks when Anthropic recorded the event. Visibility in the feed usually follows shortly after `created_at`, although it can lag, so neither field should be read as the exact time the event became visible to you.